# Troubleshooting: errors from the Compliance API security posture endpoint

`GET /v1/compliance/organizations/{organization_id}/security_posture` evaluates an organization's security controls when it is called and returns their current results, with an attestation for each control where the endpoint returns one. A successful body has `type` set to `security_posture`. When an error comes back instead, the status code narrows the cause.

**400.** Check three things:

1. The `anthropic-version` header. It is required, and omitting it or sending a value that is not an available version fails the request. The other header, `x-api-key`, is listed as optional.
2. The query string. The endpoint accepts no query parameters and offers no filter, so any parameter at all produces a 400.
3. Enablement. The Compliance API must be enabled for the parent organization of the API key.

**404.** First confirm that `organization_id` is the organization's UUID. The same status covers three situations: the ID names no organization, it names one that the API key cannot read, or it names one whose security controls are not available. A correctly typed ID can therefore still return 404.

**429.** The request went over a rate limit.

**503 with `posture_evaluation_failed`.** The evaluation could not be completed. The code appears as `error_code` inside `error.details`, and this is the only error from the endpoint that carries an `error_code`. Read the `Retry-After` header and wait that long before sending the request again.

**504.** The evaluation did not finish in time. The request can be tried again.